"Single agents with multi-agent escalation" is a hybrid architecture that Anthropic's Building Effective AI Agents guide counts among its common hybrid patterns. Simple agents handle the routine tasks. When they encounter edge cases, they automatically trigger sophisticated multi-agent systems. According to the guide, this arrangement optimizes costs while maintaining capability for complex scenarios.